**Resolving `upstream request failed` in Claude Tag**

`upstream request failed`, returned with HTTP 502 in Claude Tag's federated agent access, means the gateway or API gave Claude no answer. Check each of these for that host:

- The host name resolves in public DNS to a public IP address.
- The TLS certificate hasn't expired, matches the host name, and comes from a public certificate authority.
- The service is running and accepts traffic from Anthropic.

Before a retry of a request that changes data, look in your logs, since it might have arrived.